`EventSendParams` wraps the events that a Java client posts to a Claude Managed Agents session, and a `BetaManagedAgentsUserMessageEventParams` added to it carries the user's text. In the Anthropic Java SDK (beta namespace), this send belongs inside the `try` block of a stream that is already open, because the stream delivers only what happens after it opens.

```java
try (var stream = client.beta().sessions().events().streamStreaming(session.id())) {
    client.beta().sessions().events().send(session.id(), EventSendParams.builder()
        .addEvent(BetaManagedAgentsUserMessageEventParams.builder()
            .addTextContent("Review the auth module")
            .build())
        .build());
    // read events from stream here
}
```